**`/agents` and custom subagents in Claude Code**

`/agents` is the command that Claude Code 1.0.60 named as the starting point for creating custom subagents, which are agents a user sets up for specialized tasks. Two later releases built on the feature. Version 1.0.62 added @-mention support with typeahead for custom agents, so an agent is invoked by typing its name after `@`. Version 1.0.64 added model customization, which lets the user specify which model an agent should use.

```
/agents
@<your-custom-agent>
```